An empty `input_transformations` array on a 200 response is the passing signal for kept thinking after Claude API compaction (beta, header `compact-2026-09-04`). It must be read from the first request sent after the summary replaces the older messages, with `thinking.block_binding.prefix_mismatch_behavior` set to `"error"` (header `thinking-binding-controls-2026-08-01`) on a model that runs the prefix check, such as Claude Fable 5.1. That result means no thinking block failed the check or was dropped. The compaction response itself carries no verdict on the matter. In Python, where `third` is that follow-up response:

```python
print(f"Dropped thinking blocks: {len(third.input_transformations or [])}")
```